**My `system` is a plain string. I remember having to rewrite it as an array of blocks to get caching. Do I really need to refactor all my calls?**

You don't, if you use automatic prompt caching. In the Claude API TypeScript SDK, automatic caching means setting `cache_control` at the top level of the request, where it caches the last cacheable block. The marker isn't attached to the system prompt, so `system` can remain a string:

```typescript
const response = await client.messages.create({
  model: "claude-opus-5-6",
  max_tokens: 16000,
  cache_control: { type: "ephemeral" },
  system: "You are an expert on this large document...",
  messages: [{ role: "user", content: "Summarize the key points" }],
});
```

The array form you remember belongs to manual caching, where a system text block carries its own `cache_control`.